**Recipe: end customer billing, clear the tokens, keep serving**

This Python recipe is for Linked billing in Claude Platform OAuth, which is in beta. It suits an app that has decided to cover a customer's requests itself.

*Step 1: revoke.* The request goes to `auth.claude.com` and carries the app's client authentication: the client ID and a client assertion, which is a JWT read from the file that `CLIENT_ASSERTION_FILE` names. Installing the Anthropic SDK also provides `httpx2`.

```python
import os
from pathlib import Path

import httpx2

assertion_file = Path(os.environ["CLIENT_ASSERTION_FILE"])
body = {
    "connection_id": "ocon_01HV9Z",
    "client_id": "clid_01ABcDeFgHiJkLmNoPqRsTuV",
    "client_assertion_type": "urn:ietf:params:oauth:client-assertion-type:jwt-bearer",
    "client_assertion": assertion_file.read_text().strip(),
}
response = httpx2.post("https://auth.claude.com/v1/oauth/revoke", json=body, timeout=10)
if not response.is_success:
    raise RuntimeError(f"Revoke failed: {response.status_code} {response.text}")
```

The `connection_id` is the one stored when the customer was linked.

*Step 2: delete the tokens.* The OAuth tokens of an unlinked connection no longer work, so they can leave your secret store.

*Step 3: expect two errors.* Any code path that still bills the customer receives `403 user_profile_billing_not_authorized`. A path that authenticates with the customer's access token can receive `401 authentication_error` instead, so handle both.

*Step 4: change who pays.* Send the customer's requests with `bill_to: "self"`. They are served as before, and the cost falls on you.

*Step 5: keep your record of the profile.* Unlinking does not delete the customer's user profile. It remains in your organization with the status **Unlinked**.